To learn which partner application a member wanted Claude to copy an artifact into with "Send to", read the tagged ID of that partner's MCP directory listing, which is the listing's public ID. The member's Claude app supplies this value, and it goes through no independent verification. In the Compliance API feed at `GET /v1/compliance/activities`, every `claude_artifact_partner_send_requested` activity carries it as `partner_mcp_directory_server_id`, and every one also carries `claude_artifact_id`.